While sketching an architecture diagram for a board-game rules assistant, a developer labels each component with what it keeps and for how long. He reaches the periodic job that reviews old conversations and rewrites the agent's notes, and he is unsure what to write.

That job is a dream, a Claude Managed Agents feature in research preview on the Claude API that builds a reorganized memory store from an existing store and past session transcripts. Dreams are not eligible for zero data retention (ZDR). One exception exists: self-hosted Managed Agents under Legacy ZDR. Sessions are stateful resources, and their transcripts persist until someone deletes them. For the diagram, the accurate label says that transcripts stay in place until deleted. If he wants old rules conversations gone, he has to delete them himself.